An account executive named Luis lives in Salesforce all day and pastes deal notes into Claude by hand. His colleague in recruiting wants something ready-made for hiring work too.

Both should look at Claude's plugin library, found under Customize, Plugins, Discover. It is a growing collection for common knowledge work, including sales, finance, legal, marketing, HR, engineering, design, operations, and data analysis. Each plugin arrives pre-configured with the skills and connectors relevant to its function.

Not every entry comes from Anthropic. Partners build some of them, such as Salesforce in Claude and Intuit QuickBooks in Claude, and those bundle the partner's own connectors and skills. Luis can add Salesforce in Claude, while his colleague can pick an HR plugin. The full collection of Anthropic-built plugins is on GitHub. Plugins are available on all plans, though Enterprise admins may restrict which ones can be installed.